The General Translation connector, listed on the Claude marketplace, lets Claude publish translations on the General Translation CDN (content delivery network) and unpublish them again. General Translation is an AI localization platform for software teams. Tools in this connector that publish content ask for confirmation before they run, so the user confirms a publish before Claude carries it out.